**Q: I assumed the Zoom Contact Center scope that sends messages would also list the message history calls. Is that how it's organized?**

It isn't. Zoom Contact Center messaging uses two classic OAuth scopes, and the history APIs are listed under the read one. According to the scopes reference in the Zoom plugin (anthropics/knowledge-work-plugins), `contact_center_messaging:write:admin`, described as "send message", has one associated API: Send a message.

History is associated with `contact_center_messaging:read:admin`, described as "Get message". It has three associated APIs: List message history, List email message history and List work item message history.